**Writing large Zoom recordings to Google Cloud Storage**

For large recordings headed to Google Cloud Storage, the setting flagged as important is `resumable: true` on the write stream. The Zoom download is piped into that stream; a `finish` event yields the `gs://` path, and an `error` event rejects the promise.

```javascript
const gcsFile = bucket.file(filePath);

const writeStream = gcsFile.createWriteStream({
  metadata: {
    contentType: getContentType(file.file_extension),
    metadata: {
      meetingUuid: meetingUuid,
      fileType: file.file_type
    }
  },
  resumable: true  // Important for large files
});
```

The library is `@google-cloud/storage`, and the function is `uploadToGCS` from the Recording Download Pipeline in the partner-built Zoom plugin in anthropics/knowledge-work-plugins.